A technology director at a regional insurer has a claims system written decades ago. She wants it moved to something newer, but she worries that the rules deciding payouts will quietly change along the way. She is looking for a tool aimed at exactly that tension.

Anthropic's code modernization solution page on claude.com positions Claude Code for this job, calling it "the agentic modernization tool for enterprise legacy systems." Anthropic says Claude Code helps leading enterprises modernize legacy codebases, meaning older software still in use, by assisting with scalable migration while maintaining business logic integrity. Business logic is the set of rules a company's software encodes, such as her payout calculations. The claim pairs her two concerns: moving a large body of code, and keeping those rules intact. The page offers a "Speak with sales" option.